**Bug report: hard-coded model ID blocks the Amazon Bedrock rollout of Claude Mythos 5.1**

*Summary.* Our Python service stores a single model ID for Claude Mythos 5.1 and sends it to every platform. That held up while we used only the Claude API, but the planned move to Amazon Bedrock needs a different string.

*Current code.*

```python
MODEL_ID = "claude-mythos-5-1"
```

*Expected behavior.* The ID should follow the platform. Claude Mythos 5.1 is offered in six places, and four of them accept the plain string above: the Claude API, Microsoft Foundry, Claude Models on Google Cloud (Google managed) and Claude Models on Google Cloud (Anthropic managed). The remaining two are both Amazon Bedrock offerings, and each has its own prefix.

*Proposed fix.*

```python
def mythos_model_id(platform: str) -> str:
    if platform == "amazon-bedrock":
        return "anthropic.claude-mythos-5-1"
    if platform == "amazon-bedrock-runtime":
        return "global.anthropic.claude-mythos-5-1"
    return "claude-mythos-5-1"
```

The `platform` labels are our own names. The first branch serves Amazon Bedrock, whose ID begins with `anthropic.`, and the second serves Amazon Bedrock (bedrock-runtime), whose ID begins with `global.anthropic.`.

*Comment from triage.* A correct ID is only half of what a new team needs. Claude Mythos 5.1 is restricted to organizations verified through Anthropic's verification programs. Our partner company asked to reuse this helper, so please add to the README that an organization seeking access applies to whichever program covers its use case, such as the Cyber Verification Program.

*Comment from the product owner.* The README should also stop describing this as a distinct model family with special pricing. Verified organizations receive the same model as Claude Fable 5.1, and neither the specifications nor the prices differ between the two.